**A skeleton for a tool that writes data**

Having shipped only lookups so far, Owen is asked to let staff reserve rooms through Claude, and he wants a shape that copes with an API going silent mid-request.

In version 2 of the MCP Python SDK, the decorator's annotations declare that the tool changes data but only adds to it. The API call sits in a `try` block, and `httpx2.RequestError`, from the HTTP library that comes with the SDK, signals that no reply arrived. A missing reply or a status of 500 or higher raises a do-not-retry `ToolError`, which marks the result as failed:

```python
@mcp.tool(
    annotations=ToolAnnotations(
        read_only_hint=False, destructive_hint=False
    ),
)
async def book_room(room_id: int, day: date, hour: int) -> dict[str, Any]:
    """Book a room for one hour. Use an id from find_available_rooms."""
    try:
        response = ...  # use await api.post() to send the booking
    except httpx2.RequestError:  # the API didn't reply
        response = None

    if response is None or response.status_code >= 500:
        raise ToolError(
            "The booking may or may not have gone through. "
            "Do not retry or book another room. Ask the person to check."
        )
```

Owen still checks for other errors before reporting success.